A moving company's alerting rule fires whenever a Claude security control turns to "failed". The developer expected it to catch lapsed sign-offs too, but one expired over the weekend and the rule stayed silent.

What follows a lapse depends on the kind of control in Security posture. A manual control is decided by a person, because Anthropic cannot read the setting; `oauth_conditional_access` is one. With no attestation (a person's recorded statement) in effect, it is rated Not attested, `not_attested`, and not `failed`. An automatic control such as `sso_enabled` goes back to following its check of the current value against the recommended value, so it may pass or fail.

When reading `rating` from the Compliance API's Security posture results endpoint, the rule should match `not_attested` as well as `failed`.